An event-planning agency uploads a spreadsheet of staff to a small tool that brings each person into the company's Claude organization. On the second upload, several rows fail with a 400 status, although the addresses are valid and the first run worked.

For a Claude Enterprise organization, the Admin API endpoint `POST /v1/organizations/invites` rejects duplicates. It returns 400 in two such cases: a pending invite already exists for the email address, or the address already belongs to a member. The response names the existing resource, so the tool can show which invite or member blocked the row. Rows left over from the first upload fall into one of those cases while the invite is pending or after the person has joined. To check ahead of time, call `GET /v1/organizations/invites` with `statuses[]=pending`, using a key with the `read:members` scope.